**Briefing: What If Explorer, a plugin by Lumin**

What If Explorer is a plugin listed in the Claude plugin marketplace on claude.com. Its page is at https://claude.com/marketplace/plugins/what-if-explorer.

*Maker.* The listing credits the plugin with the line "Made by Lumin." Lumin is therefore the maker of What If Explorer, while claude.com is the site that carries its listing.

*Status.* The plugin is labeled "Anthropic verified." That label appears beside the description and is separate from the maker credit: the verification is Anthropic's, and the plugin is Lumin's.

*Purpose.* The listing describes the plugin in one sentence: "Discover possibilities you haven't considered: what-if questions and niche assumptions grounded in real-world events."

That sentence has three parts. The first is the goal, which is to bring up possibilities that a user has not yet thought of. The second is the means, and the listing names two of them: what-if questions and niche assumptions. The third is the grounding, which the listing places in real-world events. All three are the listing's own claims about what the plugin offers.